**What computer use lets Claude do**

Computer use, the Claude feature for controlling a desktop environment, gives Claude five kinds of ability:

- Taking screenshots to see what is on screen
- Clicking buttons and links
- Typing text into forms and applications
- Navigating between different applications and browser tabs
- Following multi-step processes that require visual feedback

Through these actions Claude performs a task on the computer instead of only explaining how it would be done.